**If I paste auth docs into Claude.ai, I assume I get a summary and nothing I can actually implement. Right?**

Anthropic claims more than that. Its guide "How to integrate APIs seamlessly" (October 27, 2025) says that when you paste API documentation into Claude.ai and ask specific questions about authentication, you get concrete implementation guidance. It names three topics: handling token expiration, writing refresh logic, and rotating credentials. The guide says you get this without parsing through pages of vendor documentation yourself. It positions Claude.ai as the place to understand authentication requirements before implementation, and Claude Code, the agentic terminal tool, as the one for implementing complex authentication flows across multiple files.